**Restricting shell commands at the operating-system level**

Permission rules match tool calls, so when you need the operating system to restrict which files and network destinations Claude's shell commands can touch, Claude Code offers the sandbox. Enable it during a session with `/sandbox` on macOS, Linux or WSL2. Existing `Read` deny rules and `WebFetch(domain:...)` rules carry over to it. If the goal is to confine the Claude Code program itself, a container or virtual machine is the tool to use, because the sandbox does not serve as a security boundary.